`Cloud Storage reports` works as a name for a credential in a Claude Tag Bundle, since it is a single line, has visible text and lacks the characters `sk-ant-`. A name with a line break would fail, and so would a blank one or one with `sk-ant-` in it. The name can't be skipped either. In the Claude Tag API (a beta, for Claude Enterprise organizations only), it is sent as the required string `display_name`.